Having a mod installed that hooks tool calls stopped being a reason for a startup refusal in Claude Code 2.1.327. The feature affected is Code Mode, which previously would not start in that situation. The change left administrator control in place, since managed settings remain a way for an administrator to keep Code Mode turned off.